**Q: I assumed the Clinical Trial Protocol Draft Generation skill was a finished product. Can I just upload it to Claude as is and start drafting?**

It isn't a finished product. The Clinical Trial Protocol Draft Generation skill is a sample skill, offered as a starting point for you to customize for your own use cases. Two things come first. Read the skill's README.md file before you use it. And before you upload it to Claude.ai, review the skill thoroughly and make edits and adjustments so that it fits how you work. Individual users adapt it to their own workflow, while organization owners on Team and Enterprise plans adapt it to their organization's workflows.